A production scheduler has a line starting on a fixed week and fears that vendors will quote whatever turnaround suits them without ever learning when the plant needs parts.

Step 3 of the `supplier-quote-request` skill in Anthropic's Claude for Manufacturing plugin addresses this by stating the buyer's delivery requirements in the quote request, alongside the volume. These are the required first article date and the production schedule the part has to land against. The step is distinct from Step 6, whose mandated bid structure asks the supplier to quote its own lead time; Step 3 says what the buyer needs before any supplier responds. Claude pulls the date and schedule from open demand and planning data where available. Where neither exists, it asks directly and says that the dates were supplied rather than sourced.